**Finding out why a scheduled task did not run**

A person whose scheduled Cowork or Code task was due but had not begun could, from 2026-11-10, read the cause on the task's card, in wording such as "Waiting for its previous run to finish". Other outcomes appeared there as "Didn't run", "Needs input", "Last run failed" and "Last run failed, will try again". These labels are the run status feature, which Claude Desktop v5.1231.0 introduced for tasks running on the person's computer. That version shipped with Claude Code 2.1.321.